**Q: Rescaffold from scratch every time we want the agent to do something new? Seems wasteful.**

No. The Claude Code plugin for Claude for commerce, Anthropic's open-source shopping and merchant agent blueprint, has a command for incremental growth:

```text
/add-commerce-flow
```

It adds a single flow to an agent that already exists. Three things happen for that flow: its skill is copied in, the tools it calls are wired up, and its first eval cases are written. To add several flows, take them one at a time. `/scaffold-commerce-agent` is the command for creating a new agent, while `/add-commerce-flow` extends one that you have.